**What an MCP server may not send on a task's listen stream**

A developer building a Model Context Protocol (MCP) server might want to report more about a long-running task than its status. The Tasks Extension (SEP-2663, created 2026-04-27) lets servers push status through `notifications/tasks` once a client has sent `subscriptions/listen`, but it forbids two other notification types on that stream for a task. The same two are unsupported for tasks generally in that specification. They are `notifications/progress` and `notifications/message`.